Ruth needs the client feedback left on a website prototype, but her saved link now opens a version in Claude with no comments in it.

Chats and comments don't move from standalone Claude Design to Claude. They remain in the moved project's read-only copy, and a link to the project usually opens the artifact in Claude instead. Ruth opens the project from the standalone version's home page to read them.

She can also download the copy's files: click "Export" (or "Share" if she owns the project and it's still shared), then "Project HTML," found under "More formats" for a slide deck. The .zip has every file, including any that didn't move, but no chats or comments.

Nobody can edit the copy, chat with Claude in it, upload files, add comments, or duplicate it. Access lasts until the standalone version closes on December 14, 2026.